**Example: the `format_document` prompt and `doc_id`**

Suppose a Model Context Protocol (MCP) server has a prompt named `format_document` that expects a parameter called `doc_id`. An MCP client requesting this prompt supplies an arguments dictionary whose key matches the parameter name. In Python, the dictionary for a document named `plan.md` looks like this:

```python
{"doc_id": "plan.md"}
```

The value `"plan.md"` is then interpolated into the prompt template, so the prompt returned to the client refers to that document.